When a Mac user wants Claude to see what's in a particular app, one click on that app's window, made after double-tapping the Option key (the default shortcut, once turned on), attaches the window's contents to the message. They can type questions or context before sending. Claude Desktop offers this through quick entry, which shares application windows on macOS 12 or later with Screen recording permission granted.